A field-service app loses its connection whenever a technician drives through a valley. On returning, it finds its Claude agent paused, and the developer has been scanning the whole history to guess which requests are outstanding.

Claude Managed Agents provides that list. When you reconnect to a paused session, read the latest `session.status_idle` event: its `stop_reason.event_ids` lists the calls to answer. For custom tools, which the app executes itself, these are calls announced by `agent.custom_tool_use` events.

Before acting on a listed call, the app checks its `evaluated_permission`, and skips it if its thread has terminated or it already shows a result that the app didn't send.

One limit applies. With async tools, which let a session stay `running` while a call is outstanding, the latest idle event might not list a waiting call, so the list can be incomplete.